# Worked example: setting the model and relabeling a Bedrock agent

A developer has a Claude Managed Agents agent on Amazon Bedrock whose metadata contains `foo` with the value `bar`. Three changes are wanted: run the agent on the inference profile `us.anthropic.claude-sonnet-5-5`, record an owner, and drop the `foo` key. One request to the beta Update Agent endpoint covers all three.

```bash
curl https://bedrock.$AWS_REGION.amazonaws.com/anthropic/v1/agents/$AGENT_ID \
    -H 'Content-Type: application/json' \
    -H 'anthropic-version: 2026-10-21' \
    -H 'anthropic-beta: managed-agents-2026-04-01' \
    --aws-sigv4 "aws:amz:$AWS_REGION:bedrock" \
    --user "$AWS_ACCESS_KEY_ID:$AWS_SECRET_ACCESS_KEY" \
    -H "x-amz-security-token: $AWS_SESSION_TOKEN" \
    -d '{
          "model": "us.anthropic.claude-sonnet-5-5",
          "metadata": {"owner": "research", "foo": null},
          "version": 1
        }'
```

**Authentication and headers.** The `--aws-sigv4` option signs the call with AWS SigV4, using the access key pair given in `--user`, and the session token travels in `x-amz-security-token`. The version header is `2026-10-21` and the beta header is `managed-agents-2026-04-01`.

**The model.** Amazon Bedrock identifies the model by an inference profile ID. Here the prefix is `us.`, and it is the prefix, with `eu.` and `global.` as other examples, that decides where the model runs. The same ID could have been written as the `id` of an object instead of a plain string.

**The metadata.** The field describes changes rather than a complete map. The string value adds `owner`, or would replace it if the key existed, and the null deletes `foo`. Had `metadata` been omitted, it would have stayed as it was. The stored result must fit within 16 keys, each up to 64 characters, with values up to 512 characters.

**The version.** The update succeeds only if the server's current version of the agent is 1.